**A new clue posted in the wrong place**

Claude is investigating a checkout bug in one Slack thread. Femi, a backend developer, notices that the error only hits orders with coupons and posts that in the main channel. Nothing appears under his message, so he prepares to copy it into the investigation thread.

Under the default **Respond automatically** option, Claude Tag handles this kind of message with a hand-off. When a channel message adds to something Claude is already working on in another thread, such as a new detail about a bug it's investigating, Claude passes the message to that working session instead of replying.

Claude posts nothing in the channel when it does this, so silence under Femi's message is consistent with a hand-off. He should check the investigation thread, because Claude reports anything the new information changes in the thread where the work is happening.